**Q: My browser agent has to deploy to several clouds, and I'd like one model choice that works everywhere. Which Claude models are safe with the SDK browser and computer toolsets?**

Support varies by platform, but six models show up on all of them: Claude Opus 5.5, Opus 5, Opus 4.8, Sonnet 5.5, Sonnet 5, and Haiku 5.5. With any of these, the beta browser and computer use toolsets in the Python and TypeScript SDKs are available through the Messages API on the Claude API, Amazon Bedrock, Claude Platform on AWS, Claude Models on Google Cloud (Anthropic managed and Google managed), and Microsoft Foundry (hosted on Anthropic or on Azure).

Every other supported model has a gap. Sonnet 5.6 is absent on Bedrock, Opus 5.6 is absent on Bedrock and Azure-hosted Foundry, and no Fable or Mythos model is listed for Azure-hosted Foundry.